**"Follow-Up Actions" in `/legal-response` output**

"Follow-Up Actions" is the last part of the output format of the `/legal-response` skill, which generates templated replies to legal inquiries in Anthropic's Legal Productivity Plugin. It comes after the Escalation Check and takes the form of a numbered list. The list covers post-send actions, calendar reminders to set, and tracking or logging requirements.

```
### Follow-Up Actions
1. [Post-send actions]
2. [Calendar reminders to set]
3. [Tracking or logging requirements]
```